Release signatures for Claude Enterprise MCP tunnels come from Anthropic's release workflow, which signs the Helm chart, the `tunnel-gateway` image (the proxy), and the `tunnel-client` image. Helm, Argo CD, and Docker do not check them. The check falls to the engineer who deploys the tunnel stack, who uses cosign 3 or later to verify both the signatures and the provenance. This happens before each install and again before each upgrade.